`passed` and `failed` are two of the four results that a control (a recommended setting or practice) can have in claude.ai Security posture; the others are `not_attested` and `descriptive`. `passed` means the control meets the recommended value, or that an attestation of Completed or Accepted risk is in effect. `failed` means the control does not meet the recommended value or is attested as Failed (`control_failed`). An attestation is a person's recorded statement about the control.